`minimumVersion` is a Claude Code managed setting that acts as a version floor for auto-update: it prevents auto-update from installing anything below an org-wide minimum. `requiredMinimumVersion` and `requiredMaximumVersion` work at a different moment. They define an org-approved range, and Claude Code refuses to start when the running version falls outside that range.